An analyst who can describe the data they want in ordinary words can have Claude turn that description into SQL suited to their dialect and written to best practices. A request such as the one below does this:

```
/write-query Count of orders by status for the last 30 days
```

The text after the command is the description of the data needed. The command belongs to the `write-query` skill, part of the Data Analyst plugin that Anthropic publishes in the anthropics/knowledge-work-plugins repository on GitHub.